An organization owner has a hardware refresh next month and wants staff to carry their Claude work to the new machines. He spends ten minutes in Claude Desktop looking for the switch and finds nothing, because it lives elsewhere. In Claude for Government, the setting is named **Export and import between computers**, and it is turned on from the admin portal in a web browser, not from Claude Desktop.

In the portal, he goes to Settings, then Config, then Product availability. He opens **Export and import between computers**, turns the switch on, and selects **Save changes**. Before saving, he should know that the setting is off by default and that the zip file members export is not encrypted.